A tool use in Claude Code can be approved silently, held for a prompt, or blocked, and one settings key covers each outcome. To skip the prompt, list the tool use in `permissions.allow`. To be asked first, put it in `permissions.ask`. To stop it, add it to `permissions.deny`. The permission mode that new sessions get by default comes from `permissions.defaultMode`. All four sit under `permissions`, which Claude Code accepts in `~/.claude/settings.json`, `.claude/settings.json`, `.claude/settings.local.json`, and organization-deployed managed settings.